`latest_version_id` tells you where to read `release_notes` when the thing in question is a whole plugin. In the Claude Platform Plugins API, the notes are compared on a version. To judge whether a plugin came from your failed Create a plugin call, read the version that the plugin's `latest_version_id` names and compare its `release_notes` with your uploaded value. A `null` there means that you treat the plugin as not yours.